Kenji, a platform engineer, maintains his company's internal plugins in a repository that syncs into its Claude Enterprise organization. Several colleagues also add skills straight to the organization's library. He was about to keep a spreadsheet of which commits and additions had been checked for misuse.

Claude's skill and plugin security scanning on the Enterprise plan handles both paths. Each new version of a skill or plugin added to the organization's library is scanned, whoever adds it. A plugin synced from a repository is scanned each time a sync brings in a new version, so Kenji's later changes are checked too. A plugin's scan covers the skills and hooks inside the plugin.

Two limits matter for his setup: MCP servers aren't scanned, and versions the organization already had when scanning was turned on aren't scanned until an upload, edit, or sync replaces them.